**Why a failed ed25519 check doesn't block a webhook in the MCP Inspector**

The MCP Inspector web client never rejects an MCP Events webhook delivery over its ed25519 (`v1a,`) signature result, nor does it enforce the egress IP ranges it shows. What counts is the `v1,` HMAC computed over the Inspector's own secret. The ed25519 outcome is reported for information only, as a badge on each delivery to the Inspector's receiver in the occurrence log, reading **v1a verified**, **v1a failed**, **v1a absent** or **v1a not checked**.